**Q: I've written plenty of JSON-to-table converters and want mine to match the Bio-Research plugin. How does it name the per-sample fields for cell counts?**

Per-sample values sit in the entries of the `measurement-document[]` array of the ASM JSON, and the instrument-data-to-allotrope skill in Anthropic's Bio-Research plugin maps them in its flattening guide like this:

```
measurement-document[].
  sample-identifier              → sample_id
  viable-cell-density.value      → viable_cell_density
  viable-cell-density.unit       → viable_cell_density_unit
  viability.value                → viability_percent
```

Two of these are renames that go beyond swapping hyphens for underscores: `sample-identifier` shortens to `sample_id`, and the viability value becomes `viability_percent`. Viable cell density is split across two columns, with the number in `viable_cell_density` and the unit in `viable_cell_density_unit`.